When Claude follows neither of two organization-wide rules dependably, one possible cause is that the rules conflict. Reading the full text together helps an owner catch such contradictions, and revisiting it as needs change makes it possible to delete guidance that no longer applies, which keeps responses focused. Both habits are recommended upkeep for organization instructions, the custom instructions that Owners and Primary Owners set on Team and Enterprise plans.